**Parsing review items without breaking on new types**

A parser for flagged messages from the Claude API's beta Get Review Item endpoint (`GET /v1/compliance/review/items/{item_id}`) may meet a `type` value it has never seen, and it should accept that value. New types can show up in the reason an item is readable (`read_reason`), the sender (`actor`), a cloud sender's account (`provider`), the item-specific data (`details`), the stored exchange (`content`) and the explanation for missing content (`content_unavailable_reason`). These all belong to the returned `BetaComplianceReviewItem`.